A woodworker sells cutting boards at weekend markets and has no online store. His pictures sit in a folder on his laptop, and he wonders whether he can still get product posts made.

He can. The social-content-engine skill in Anthropic's small-business plugin pulls photos and prices from Shopify when it is connected, but it has a fallback for when it isn't: the owner's photo folder plus whatever the brief states. The skill calls this a complete path. It costs two manual steps, an upload and a typed price. One condition comes with it: the typed price "needs confirming out loud before anything publishes." So the woodworker uploads a photo of the board, types its price, and confirms that price before the post goes out. The skill treats a wrong price in a public post as the most expensive error it can make.